An outside counsel who keeps separate folders for each engagement asks for an AI policy draft and is asked which matter it is for. Her in-house friend never sees that question.

The difference is a setting. The policy-starter skill (ai-governance-legal plugin, Anthropic's claude-for-legal repository) checks `## Matter workspaces` in the practice-level CLAUDE.md. When `Enabled` is `✗`, the default for in-house users, it uses practice-level context and the matter machinery stays invisible. When workspaces are enabled and no matter is active, Claude is told to ask the user to say `practice-level` or run:

```
/ai-governance-legal:matter-workspace switch <slug>
```

Claude then loads that matter's `matter.md` for context and overrides, and writes outputs to the matter folder:

```
~/.claude/plugins/config/claude-for-legal/ai-governance-legal/matters/<matter-slug>/
```

The skill tells Claude never to read another matter's files unless `Cross-matter context` is `on`.